**How do I let self-hosted Claude Managed Agents talk to an MCP server whose hostname resolves to a 10.x address?**

List the hostname twice in the settings file: once in `mcp.allowed_hostnames` and once, without a port, in `mcp.private_hostnames`.

```yaml
mcp:
  allowed_hostnames:
    - mcp.internal.example.com
  private_hostnames:
    - mcp.internal.example.com
```

Then apply the change. The second list is needed because the server otherwise connects to an allowed Model Context Protocol (MCP) hostname only at a public address. This approach is for names that resolve into `10.0.0.0/8`, `172.16.0.0/12`, or `192.168.0.0/16`, and you should use it only when you control the name's DNS records.